A robotics team lead watches an agent's first attempt at a task stop short of the goal and is about to call it a failure. Nate Schmidt of Cursor had a similar moment, recounted in Anthropic's July 2026 customer story. He gave Claude Fable 5 a one-line prompt in a programmable space-flight simulator, to build a rocket and land it on the moon, the same prompt he had given Claude Opus. The rocket parked in low orbit and came back down. Reading the transcript, Schmidt found this was deliberate: Claude Fable 5 wanted an initial orbital mission to collect telemetry and inform the next trip. A few attempts later, a lander was on the moon. The run took a couple of hours, against Opus's twelve-plus with no result.